A ticket in the backlog of a furniture-assembly help bot says "build a service that signs identity tokens for our jobs." The team believes that calling Claude without a stored key requires producing those tokens themselves.

For Workload Identity Federation, the needed JWT is already available to the workload on most platforms. It comes from one of these places:

- A Kubernetes projected service-account token
- The Google Cloud metadata server
- The Azure Instance Metadata Service (IMDS)
- The GitHub Actions OIDC endpoint

If the bot runs on Kubernetes, the projected service-account token serves as the JWT. Inside it, the `iss` claim identifies the provider, while `sub` and other claims identify the particular workload. The Anthropic SDK exchanges this JWT for a short-lived access token to the Claude API, so the team can probably close the ticket.